**Choosing a user-facing message when a Zoom breakout call fails**

Telling a user why a breakout room operation failed takes two pieces of information from the Zoom Web SDK error object: which method failed and what the error text says. The first is in `error.method`, which a `switch` statement branches on. The second is in `error.errorMessage`, which is searched for a phrase with `includes()`. One branch looks like this:

```javascript
switch (error.method) {
  case 'assignUserToBreakoutRoom':
    if (error.errorMessage.includes('not host')) {
      alert('Only host/co-host can assign participants');
    }
    break;
}
```

This method-then-message pattern is the "Error Handling" best practice in the breakout-rooms reference of the Zoom plugin for Claude, where the example function is named `handleBreakoutError`.